The preserved-thinking check on the Claude API verifies replayed thinking blocks against the system prompt, tools and messages that preceded them, so it has no work when a request carries no thinking. Three situations cause this. The first request of any conversation replays nothing by definition. An adaptive-thinking model may answer a short turn without producing a thinking block. And a harness, the application code assembling requests, may strip thinking before sending.